The MCP connector attached a public GitHub MCP server to a triage agent in an Anthropic test on Claude Sonnet 5, dated August 19, 2026. Three runs with the server's toolset deferred cost $0.56 per run, against $0.70 for three runs with it loaded, a 20% reduction. Each arm answered 17, 16 and 16 of the 20 issues correctly. The requests contained no tool search tool. Loaded runs called the server's `issue_read` tool 3 or 4 times each, whereas deferred runs called none of the server's tools.